A graduate student keeps three years of bird survey counts in a SQLite file. Her adviser wants the yearly totals and the trend, and he always follows up by asking how she got there.

The Analytics Agent plugin in the Claude marketplace includes a skill named `ask` that fits this job. The skill gets a number from data and shows how it was calculated, presenting the result as a card. It is meant for questions that need a number from a warehouse, a database, a CSV file or a SQLite file, so her survey file is a supported kind of data. The examples given for `ask` are totals, rates, trends and the question "how do we calculate this?" Her adviser's requests for totals and a trend are both on that list, and the card shows the calculation he will ask about.